**Questions and answers about the Quickchat AI plugin for Claude**

Quickchat AI is a plugin in the Claude marketplace for working with a customer support AI Agent. These answers reflect what its marketplace listing claims.

**Do I need an account?**
Yes. At the first connection you either sign in to Quickchat or create an account. The listing describes the new account as free.

**Where can the AI Agent go live?**
The listing gives seven options. Email and your own site are two of them. The other five are Slack, Instagram, Telegram, Discord and WhatsApp.

**How do I see how the AI Agent is doing?**
The plugin lets you review its handoffs, its conversations and its CSAT, which is short for customer satisfaction.

**What about cases that a person should handle?**
The plugin lets you triage what needs a human. The listing names this alongside the review of conversations, CSAT and handoffs.

**What can I change about the AI Agent?**
Four things are open to improvement through the plugin: Procedures, AI Actions, settings and knowledge.

**Do I have to switch to another application for review and improvement?**
According to the listing, no. Reviewing, triaging and improving the AI Agent are all described as tasks that can be done without leaving Claude.